The `anthropic-java-core` artifact carries more than the core logic of the Anthropic Java SDK: its published form includes a configuration file with keep rules for ProGuard and R8. Those rules are the reason the SDK stays usable with both tools despite relying on reflection. ProGuard and R8 should detect and apply the published rules automatically. A developer can also copy the keep rules by hand if that turns out to be necessary.